**Asking Claude for something you need only once**

For a task that will not come around again, the direct route is to explain the request to Claude in the conversation: say what you want and let Claude work from that. Packaging the instructions into a folder with a `SKILL.md` file, which is what creating a custom skill means, is meant for recurring work that needs consistent results. A single, non-repeating job is one of the cases where a custom skill is the wrong choice.